Real USPTO serial and registration numbers are what identify the filings in the results of one trademark plugin for Claude, and the results also include links back to gleanmark.com. The plugin whose listing describes its results this way is GleanMark, which gives Claude live access to U.S. trademark filings and is offered through the Claude marketplace.